A developer building a game-master bot for a text adventure wants Claude to start with no visible tools, unlocking each as the story advances. They mark every entry in `tools` with `defer_loading: true`, and the first request comes back with a 400 error whose message mentions `defer_loading`.

In the Claude API, `defer_loading: true` holds a tool out of Claude's context until a message or tool search result refers to it. A request in which all tools are deferred can get that 400 error.

The fix is to declare at least one tool without `defer_loading: true`. A tool that the game needs from the opening scene, such as a dice roller, is a natural pick. Make that choice on the first request, since turning `defer_loading` on or off later counts as changing `tools` on models with preserved thinking.